**Speaker notes: a five-minute talk on effort settings for Claude Fable 5**

*Slide 1, the setting.* Start by defining the term for people new to the Claude API. Effort is a level you choose for each request, and it is one of the levers that trade cost for intelligence. The talk covers two levels, `medium` and `low`, each compared with the model's default.

*Slide 2, the result for `medium`.* Anthropic measured Claude Fable 5 on four benchmarks: WideSearch, DeepWideSearch, BrowseComp and GDPval. On every one of them `medium` reached the accuracy of the default for about 70% to 87% of the default's cost. Say it plainly: on these four, the extra spend on the default produced no gain that Anthropic could measure.

*Slide 3, the result for `low`.* This one is a real trade. Cost per task dropped by a third to a half, and scores dropped by 1 to 3 points. Ask the room whether their product could absorb that loss.

*Slide 4, how much evidence.* Give one example of sample size. The GDPval run took place on August 2, 2026, covered 210 tasks from the released gold set, and allowed one attempt at each.

*Slide 5, the warning.* Many of the benchmarks Anthropic cites are public, so a model might have met the tasks in training. Such exposure can raise scores and move costs, and not by the same amount for every model or setting. Since the talk compares settings, this caveat applies directly.

*If someone asks "can we switch today?"* Answer that the figures are a guide and describe Claude Fable 5 only. The next step is to run `medium` and `low` on our own tasks.